**An Owner asked me which CA our Docker Compose deployment of the Claude Enterprise MCP tunnel uses. I've got SSH access and not much else. What exactly do I type, and where?**

Go to the install's deployment directory and run this:

```bash
sudo cat data/ca.crt | openssl x509 -noout -fingerprint -sha256 | cut -d= -f2 | tr -d : | tr A-F a-f
```

It prints the fingerprint of the certificate authority (CA), 64 hexadecimal characters that identify the install's entry under **Certificates** on the tunnel's page. If hosts were added to the install, SSH into the first host, because that is where the command has to run.

Two cases need a different route. Before release 3.0.0, your Anthropic account team supplies the fingerprint. With your own server certificate, fingerprint the `ca.crt` of the CA that signed the deployed `tls.crt`.